**When exactly does the clock start on a Claude prompt cache entry?**

*I'm modelling expiry in a scheduler and was going to stamp the time when the last output token arrives.*

Stamp the time the request starts instead. An entry's lifetime (its TTL, either 5 minutes or 1 hour) runs from the start of whichever request wrote or read it, so the time Claude spends generating is deducted from the window.

Take a 5-minute entry and a response that needs 4 minutes to generate. By the time your scheduler sees the final token, roughly 1 minute remains, and the next request must start within that minute to hit the cache. A scheduler that counts from completion would believe it had five minutes left and would send requests after the entry had expired.